An HTTP 400 from Update API Key, the beta Claude API call that changes an organization's existing key through `POST /v1/organizations/api_keys/{api_key_id}`, can carry an endpoint-specific code in the body at `error.details.error_code`. Two codes are paired with status 400 for this endpoint: `org_api_key_limit_exceeded` and `workspace_api_key_limit_exceeded`. The Claude API's general HTTP errors remain possible on this endpoint as well.